**`profile_stale_allow` (Anthropic Sandbox Runtime, Windows alpha)**

`profile_stale_allow` is the warning srt gives for a path whose access entry could not be removed when `initialize()` refreshed the user-profile read grant, for example because access was denied or the volume was unreachable. Such a run has finished, so the session still starts. `getWindowsProfileReadWarnings()` lists each path under this warning at every start until the entry is gone, and `getWindowsProfileReadRefresh()` returns the run's result. A path listed in the warning may stay readable to sandboxed commands until its entry is removed.